**I figured activating external storage was just part of the create call in the Anthropic Python SDK. Is there really a second method? And how would I get rid of an entry later?**

There is a second method. On the beta resource `client.beta.organization.external_storage`, `activate(external_storage_id)` is a call of its own, separate from `create`. It sends POST /v1/organizations/external_storage/{external_storage_id}/activate and returns `BetaExternalStorage`.

For removal, call `delete(external_storage_id)`. That method sends DELETE /v1/organizations/external_storage/{external_storage_id}, and its return type is different: you get a `BetaDeletedExternalStorage` back. Each of the two methods takes only the external storage ID.

```python
storage = client.beta.organization.external_storage.activate(external_storage_id)
deleted = client.beta.organization.external_storage.delete(external_storage_id)
```